An IT support technician gets a puzzled message from a colleague: PDFs convert to text without trouble on her machine, but a slide deck will not convert at all. She is using the doc-extract skill from Anthropic's Claude for Healthcare plugin and never ran its setup.

The pattern matches how doc-extract behaves without setup. When `bun install` has not been run, PDFs still work through a fallback, `pdftotext -layout`, provided poppler is installed on the machine. Other binary formats have no such fallback and require liteparse, the extraction package that setup pulls in. Her PDFs are going through `pdftotext`, and the PPTX file has nothing to handle it.

The technician has her run the one-time setup in the skill directory:

```bash
cd <this skill dir> && bun install
```